**Debugging a long transcript. How do I work out whether a declared tool was on offer to Claude at turn N?**

With mid-conversation tool changes, a beta of the Claude Messages API that needs a beta header and a supported model such as `claude-opus-5-6`, three things decide it.

Start from the declaration. A tool listed in `tools` is offered from the first turn by default. If it was declared with `defer_loading: true`, it is withheld until a `tool_addition` block surfaces it.

Then read the `role: "system"` messages in order up to turn N. A `tool_removal` block withdraws the tool, and it stays withdrawn until a later `tool_addition` offers it again. Every block applies from its own position in the conversation onward, so blocks that come after turn N tell you nothing about that turn.